**MCP tunnel, Helm, manual credentials (`setup.enabled: false`). Steps to rotate the tunnel token?**

There are three steps for a Claude Platform MCP tunnel (research preview) deployed with the Anthropic Helm chart and no programmatic access. Begin in the Claude Console: open the tunnel's detail page and click **Rotate token**. Next, write the new token into the `mcp-tunnel-token` Secret, and finish by restarting the Deployment:

```bash
kubectl -n mcp-tunnel create secret generic mcp-tunnel-token \
  --from-literal=tunnel-token='eyJ...' --dry-run=client -o yaml | kubectl apply -f -
kubectl -n mcp-tunnel rollout restart deploy/mcp-tunnel
```

Substitute your new token for `eyJ...` and keep the key name `tunnel-token`. Run both commands promptly, because the click invalidates the previous token at once.